**I figured more detail is better, so my CLAUDE.md is several pages of prose. Claude Code now ignores half of it. What should be in there?**

Length is likely the problem. `CLAUDE.md`, the project file that Claude Code loads automatically in every session, should stay under two screens, since longer files get skimmed.

Fill it with things tooling can't enforce and that a new teammate would get wrong on day one, such as "deploy from release, not main", "all IDs are strings" or "never call the DB directly from a route handler."

When Claude isn't following the file, make two changes. If it's too long or vague, trim it to the rules that actually matter. If rules are buried in prose, move the hard ones near the top and use imperative language: "Never X. Always Y."